**Why an uploaded Plugin file may go unread**

When a Plugin upload names a multipart part `files`, without brackets, the Claude Plugins API (Claude Enterprise organizations only) does not read that part. The file reaches the new Plugin only if the part name ends in `[]`. A correct cURL form option gives the bracketed name, the local file after `@`, and the file's path inside the Plugin after `filename=`:

```bash
-F 'files[]=@SKILL.md;filename=skills/review-pr/SKILL.md'
```

The name that Create Plugin, `POST /v1/organizations/plugins`, expects on each file part is `files[]`.